A backend developer automates nightly exports with the Agent SDK. One export stops midway whenever the server needs a confirmation, and the callback she wrote to supply that answer never fires.

This is the expected behavior for an MCP task, a long job that a Model Context Protocol (MCP) server runs itself. When such a task asks a question in an Agent SDK session or a `claude -p` run, Claude Code asks the server to cancel it. Her `Elicitation` hooks don't run, and the Agent SDK's `onElicitation` callback isn't called, so neither one can answer on her behalf.

For a job that asks questions, an interactive Claude Code terminal session is the better fit, because the task can open an elicitation dialog there to ask her for input. MCP tasks require Claude Code v2.1.304 or later.